Suppose a team runs Claude Opus 5.6 on Amazon Bedrock without an Amazon S3 bucket of its own, because AWS confirmed that zero data retention is on for that model. The team now wants to add a second model. It should ask AWS before running the new model with no bucket, since this exception in Enterprise Frontier Safeguards (EFS, a Bedrock beta) cannot be presumed to reach beyond Claude Opus 5.6.